**Finding the path of a git worktree an agent entered (TypeScript Agent SDK)**

To log where an agent's git worktree (a separate working directory of the same repository) is located, an app on the Claude TypeScript Agent SDK reads `worktreePath` from the tool result. A `message` string always comes with it, whereas the branch, `worktreeBranch`, may be left out. These fields make up `EnterWorktreeOutput`, the output type of the `EnterWorktree` tool.

```typescript
function logWorktree(output: { worktreePath: string; worktreeBranch?: string; message: string }) {
  console.log(output.worktreePath, output.worktreeBranch ?? "(no branch reported)");
}
```